**Who to contact for a non-standard Claude API rate limit**

Some organizations want a rate limit on the Claude API other than the one that comes with their usage tier, the level that ordinarily decides the limit. A team that keeps encountering 429 errors might be in this position after checking its tier at Settings > Limits. The way to pursue this is to get in touch with Anthropic's Sales team about custom rate limits.